**Taking a User out of a Claude Enterprise group**

To end one User's membership in an RBAC Group, a Claude API caller sends a DELETE request whose path names the group first and the User last. Identity-provider-provisioned groups, whose source type is `"scim"`, are an exception, because the API is not permitted to alter their membership. In the beta organization endpoints the operation is titled Remove RBAC Group Member.

```
DELETE /v1/organizations/rbac_groups/{rbac_group_id}/members/{user_id}
```